A game studio's engine has grown over many years, and its file names show it. Some sources end in `.cpp`, others in `.cc` or `.cxx`, and an old physics module uses capital-letter endings. Tomasz, the tools programmer, wants to know whether C and C++ support in Claude Code will recognize every one of these before the team adopts it.

The clangd-lsp plugin, which brings the clangd C/C++ language server to Claude Code, lists nine supported extensions in its README:

`.c`, `.h`, `.cpp`, `.cc`, `.cxx`, `.hpp`, `.hxx`, `.C`, `.H`

Tomasz checks his tree against that list. The `.cc` and `.cxx` sources are covered, and so are headers named `.h`, `.hpp` or `.hxx`. The uppercase `.C` and `.H` files in the physics module appear as their own entries beside lowercase `.c` and `.h`.